**Every tool that will be switched on by name belongs in the first tool list**

Before a conversation opens, a developer who intends to add tools later by name should place each of them in `tools[]`. Any that must stay hidden at first get a flag, as in this Python declaration:

```python
{"name": "get_forecast", "description": "Get 5-day forecast",
 "input_schema": {"type": "object", "properties": {"city": {"type": "string"}}},
 "defer_loading": True}
```

Skipping the declaration is a mistake, since adding by name surfaces only tools the request already knows. The rule governs the `tool_reference` form of `tool_addition` in the Claude API's mid-conversation tool changes beta, a feature that Claude Sonnet 5 does not support.